**`inference_geo` values and the 400 case**

`inference_geo` accepts `"us"` or `"global"`. Placed in the `model` object of a Claude Managed Agents agent, it pins the geography that serves that agent's model requests. The model must support geographic inference pinning; on a model that does not, setting the field returns a 400. This `POST /v1/agents` body pins `claude-opus-5-6` to `"us"`:

```json
{
  "name": "Report writer",
  "model": {"id": "claude-opus-5-6", "inference_geo": "us"}
}
```